Blank Metal, a firm that helps enterprises take AI from pilot to production, pays particular attention to what comes off the shelf from Claude and digs deep into what needs deep customization, Chief Revenue Officer Elli Rader said in a Q&A with Anthropic. Rader described a goal with two parts. The first is helping clients effectively use what they can without having to build and maintain a lot themselves. The second is helping them build tools and products "hyper-specific to their unique needs" when off-the-shelf options aren't enough.